A developer at a freight-tracking company has just pointed a brand-new workspace at the company's own cloud bucket. Three minutes later the bucket is still empty, and she wonders whether to tear the setup down and start again.

She should wait. Her organization uses Enterprise Frontier Safeguards (EFS), a beta offering on Claude Platform, and EFS relies on customer-owned storage, meaning a bucket in her own cloud account. When a new workspace, or a workspace with no bucket, starts using customer-owned storage, the change usually takes effect within 10 minutes, but it can take longer.

The signal to watch for is the first new object arriving in the bucket. Once it appears, she waits 10 more minutes. Her checks and her move to production should be planned around that sequence, because the initial 10 minutes is only the usual case.